`troubleshooting/common-issues.md` is the file that the Zoom plugin's Video SDK Web runbook refers developers to for field pitfalls in custom flows. The relevant heading in that file is "Real-World Integration Pitfalls (Custom Waiting Room Flows)". According to the runbook, it should be reviewed for transfers from a waiting room to the main session and for browser/CSP edge cases. The Zoom plugin is a partner-built Claude plugin in Anthropic's knowledge-work-plugins repository on GitHub.